A product-description generator for an online furniture shop sometimes returns odd copy. Its developer, working in C#, pastes text into a separate log file beside her traces and then matches entries by timestamp to work out what happened.

The Anthropic C# SDK can record content in its own OpenTelemetry traces of Claude API calls. The setting is the content mode, and it is chosen when the client is constructed: the `OpenTelemetry` property holds `Traces`, which holds `ContentMode`.

```csharp
using Anthropic;
using Anthropic.Core;

AnthropicClient client = new()
{
    OpenTelemetry = new() { Traces = new() { ContentMode = OpenTelemetryContentMode.Content } },
};
```

`OpenTelemetryContentMode` lives in the `Anthropic.Core` namespace, and the value `Content` is the one that records content. The spans reach a tracer provider, the object that collects them, when it adds `com.anthropic.sdk.csharp*` with `AddSource` and is registered before the traced call.